The Hyperlink Rule of the S&P Global plugin's `earnings-preview-single` skill is marked "STRICTLY ENFORCED". Every claim in the earnings preview, numeric or qualitative, must be wrapped in an `<a href="#ref-N" class="data-ref">` link that points to its entry in the Appendix. Each unique claim receives a sequential reference ID: `ref-1`, `ref-2` and so on. The styling is subtle, with navy color, no underline, and a dotted underline on hover.